A Java application that uses Claude Platform on AWS needs a different add-on from `anthropic-java-bedrock`: the right Anthropic Java SDK artifact is `anthropic-java-aws`. The Google side has a similar split. For Claude Models on Google Cloud (Anthropic managed), the matching dependency is not `anthropic-java-vertex` but the beta artifact `anthropic-java-google-cloud`. Whichever applies, declare it alongside the base `anthropic-java` dependency and keep both versions equal.